A part with exactly one qualified supplier stops production if that supplier has a quality problem. Discovering this while preparing a request for quote is therefore a finding in its own right, and it usually outranks the package being assembled. Claude is instructed to raise it loudly rather than leave it buried. The instruction is one of the edge cases in `supplier-escape-to-alternate-source`, a skill in Anthropic's Claude for Manufacturing plugin.